Valuation Context is required for public companies in S&P Global's Corporate Development (Corp Dev) tear sheet, defined by the tear-sheet skill in anthropics/financial-services. If the tools return valuation multiples, it must appear, and it is not cut for space: the Ownership Snapshot (Section 7) is cut first. It is not a formal valuation, because Corp Dev teams do their own discounted cash flow analyses (DCFs). Its job is to supply market context for framing a potential bid.